A florist named Ingrid stocks dozens of arrangements and wants the list cut down to the handful that matter, including any that are picking up or fading. Her second concern is that her records go back only two months.

The content-strategy skill in Anthropic's Small Business plugin has Claude sort her sales into four groups. It identifies the top 3–5 performers by the metric she chose, and the bottom 3–5 slow movers to consider holding or repositioning. It also picks out items trending up, meaning gaining momentum in the last 30 days, and items trending down, meaning losing momentum.

Her short history triggers a fallback. With less than 3 months of data, Claude uses industry seasonality benchmarks for the business's category, such as retail, services or e-commerce.